Two engineers on a library catalog assistant disagree about who adds Claude's replies and the book-search results to the conversation: their code or the SDK. They use the tool runner (beta), the SDK helper that executes tools for Claude, in Python with `claude-opus-5-6`. The answer depends on what the loop body did during that iteration.

If the body left the message history alone, the runner looks for tool calls in the message. When it finds some, it appends the assistant message and the tool results and carries on. When it finds none, the loop exits.

If the body modified the history, for example by calling `append_messages()`, the automatic append is skipped and the runner uses the state exactly as the code left it. So both engineers can be right, each for a different iteration.